# Troubleshooting: SSO succeeds in Entra ID, but Claude doesn't find the person's seat

**Applies to:** Claude Enterprise plans and Console organizations that use SCIM provisioning with Microsoft Entra ID.

## Symptoms

One or more of these may appear:

- **"Account creation is blocked."** The person authenticates through single sign-on (SSO), but Claude finds no matching provisioned account. With organization creation restricted, which is the recommended setting, the person is blocked entirely.
- **A free personal account.** Where organization creation is not restricted, the person bypasses the organization and creates or lands on a free personal account.
- **"Check which account you're signed in to."** The SSO callback shows an email that differs from the one typed at login.
- **A Claude Code error.** The Claude Code CLI reports an email mismatch during its authentication flow.

## Likely cause

Claude pairs SSO logins with provisioned seats by exact email string. SCIM, which creates the seats, may be taking the email from a different Entra user attribute than SSO does. A small difference is enough to fail the match.

## Confirming it

1. In Entra Admin Center, open Enterprise applications → [Claude SCIM app] → Provisioning → Provisioning logs. Pick a recently provisioned person and inspect **Modified attributes**. The value mapped to `emails[type eq "work"].value` is what SCIM sent to Claude.
2. Open Enterprise applications → [Claude app] → Single sign-on → Attributes & Claims and find the email claim. For an OIDC app, look in App registrations → [Claude app] → Token configuration.
3. Compare the two source attributes. If they point to different fields, the mismatch is confirmed.